**Whole numbers for year, miles and age; text for the car's name**

Year of manufacture, mileage and the primary driver's age are declared as integers in Anthropic's sample insurance chatbot for the Claude API, and the vehicle's make and model are declared as strings. A one-line explanation accompanies each value, for instance:

```python
"mileage": {
    "type": "integer",
    "description": "The mileage on the vehicle.",
},
```

All five values are marked mandatory by one more line:

```python
"required": ["make", "model", "year", "mileage", "driver_age"],
```

Both Python fragments belong to the `input_schema` of `get_quote`, the client-side tool (requested by Claude, run by the application) that returns a monthly premium.